"No effect, delete it," writes the author of a crossword-hint app after a trimmed prompt on the Claude API finishes only slightly ahead of the original. The verdict may claim more than the numbers allow.

The noise has to be known first. Running the unchanged setup twice on the eval, the project's set of quality-scored tasks, produces two timings, and the gap between them is the noise of the comparison. Suppose, in this app, those runs land at 6.1 and 6.5 seconds and the trimmed prompt lands at 6.0. Its lead is smaller than the 0.4-second gap.

A difference inside the gap is reported as "can't tell". That is a separate finding from "no change": an effect may exist, but this comparison couldn't resolve it. "Can't tell" is a legitimate result to report.